**`client.organization.telemetryDestinations`: create, retrieve and update**

`client.organization.telemetryDestinations` manages an organization's telemetry destinations in the Anthropic TypeScript SDK. `create({ ...params })` maps to POST /v1/organizations/telemetry_destinations. `retrieve(destinationID)` maps to GET /v1/organizations/telemetry_destinations/{destination_id} and takes only the ID. `update(destinationID, { ...params })` maps to POST /v1/organizations/telemetry_destinations/{destination_id}. All three return a `TelemetryDestination`.

```ts
await client.organization.telemetryDestinations.create({ ...params });                // TelemetryDestination
await client.organization.telemetryDestinations.retrieve(destinationID);              // TelemetryDestination
await client.organization.telemetryDestinations.update(destinationID, { ...params }); // TelemetryDestination
```